**How is Claude's bash tool declared in Go, Java, C# and PHP?**

*Our teams use several Claude API SDKs, and the examples I've seen only show the JSON `{"type": "bash_20250124", "name": "bash"}`.*

That plain object is the form for Python, TypeScript, Ruby and cURL. The four SDKs you list each have a type for the Anthropic-defined bash tool.

Go:
```go
anthropic.ToolUnionParam{OfBashTool20250124: &anthropic.ToolBash20250124Param{}}
```

Java, from `com.anthropic.models.messages`:
```java
.addTool(ToolBash20250124.builder().build())
```

C#, from `Anthropic.Models.Messages`:
```csharp
Tools = [new ToolBash20250124()]
```

PHP:
```php
tools: [new \Anthropic\Messages\ToolBash20250124()]
```

None of these takes an input schema, since the tool's schema is built into the model. In every language, your application still executes the commands that Claude requests and returns the results.